Total Addressable Market (TAM) is one part of the Industry Overview in the initiating-coverage skill's report template, which ships in the equity-research plugin of Anthropic's anthropics/financial-services repository. Its TAM calculation shows current TAM (2025), projected TAM (2030), the compound annual growth rate (CAGR) and a breakdown by segment, followed by a chart of TAM expansion over time by segment. It then sizes the company's market opportunity in four steps: total TAM (2030), serviceable TAM, the company's realistic share and implied revenue potential.